As part of settling a dispute, a film-restoration firm agrees to collect a royalty from any customer who passes its software on to others. The software includes FFmpeg 7.0.2, and the operations manager hopes the settlement overrides the license.

It does not. THIRD_PARTY_NOTICES.md in the anthropics/skills repository lists FFmpeg 7.0.2 under the GNU General Public License v3.0, whose section 12 is titled "No Surrender of Others' Freedom." Conditions that contradict the License, whether imposed by court order, agreement or otherwise, do not excuse anyone from its conditions. A party that cannot convey a covered work while simultaneously satisfying the License and its other pertinent obligations may not convey it at all.

The License uses this very case as its example: someone obligated to collect a royalty for further conveying can satisfy both sets of terms only by refraining entirely from conveying the Program.